At the end of a high school science lesson, students judge their own first attempt at explaining the phenomenon. Rereading the quick-write from the start of class, they identify the parts that were correct, the parts that were incomplete or wrong, and the specific evidence that revised their thinking. This self-assessment is the grades 9–12 Formative Check in the `k12-lesson-plan-creation` skill, one of the Anthropic agent skills included with Claude for Teachers.